User corrections rank highest and completed work ranks lowest when Claude has to cut detail from a session memory summary; errors come second and active work third. The pressure to cut comes from a cap: every headed part of the summary is held under 500 words, and older material is condensed so that recent material fits. Both rules appear among the compression rules of `SESSION_MEMORY_PROMPT`, the prompt used in the Claude Cookbook recipe "Session memory compaction" for the Anthropic Python SDK.